The owner of a small bakery spends part of each morning working out who covers the ovens, who is on the counter and who is away. She already chats with Claude about other things and wonders whether she could handle the rota the same way, by typing ordinary questions.

Her staff schedule lives in Planday, and the Claude marketplace at claude.com lists a Planday integration under the description "Manage Planday scheduling". It is marked as early access. The integration connects Claude directly to a user's Planday account, and its purpose is to manage scheduling, shifts and team absences entirely through natural conversation. To start, she uses the "Add to Claude" link on the marketplace listing. After connecting, questions about the bakery's shifts and absences can be asked in plain language.